A person's primary email field is what the email attribute should point to when PingFederate handles sign-in to Claude. That link is made in the Adapter Mapping, and the Attribute Contract has to include `email`. Before those two settings, an admin builds a new SP Connection from the service provider metadata in Claude's WorkOS setup flow. Details differ by version and deployment, so this is the general PingFederate approach to Claude SSO.